**Troubleshooting: List Invites returns invites that are already accepted or expired**

*Symptom.* You call the Claude API's List Invites endpoint (`GET /v1/organizations/invites`) expecting only outstanding invites, but the list also contains ones that were accepted or have expired.

*Cause.* The request has no `statuses[]` parameter. Without it, the endpoint returns `pending`, `accepted` and `expired` invites alike.

*Confirm it.* Look at the `status` field of each invite in `data`. In the documented example response, an invite object carries `id`, `accepted_at`, `created_by`, `email`, `expires_at`, `invited_at`, `rbac_group_ids`, `role`, `status` and `type`, where `type` is `"invite"`.

*Fix.* Filter by status. The `statuses[]` parameter accepts `"accepted"`, `"expired"` and `"pending"`:

```bash
curl -G https://api.anthropic.com/v1/organizations/invites \
    --data-urlencode 'statuses[]=pending' \
    -H 'anthropic-version: 2026-10-21' \
    -H "Authorization: Bearer $ANTHROPIC_API_KEY"
```

To see every invite that has not been accepted, repeat the parameter with `pending` and `expired`. Repeated values are OR'ed, so an invite in either state is included.

*Related problem: finding one person's invite in a long list.* Paging through everything is unnecessary. The `email` parameter filters by the address the invite was sent to. Matching is normalized and case-insensitive, the same behavior as the `email` filter on the Users list, so `User@Example.com` and `user@example.com` match the same invite. If you leave `statuses[]` off such a lookup, the result is not restricted to pending invites, and the returned `status` shows whether that person's invite is pending, accepted or expired.